Anneke writes code for a company based outside the United States and sends occasional contributions to the Model Context Protocol (MCP) project. She has heard that the project expects people to respect competition law, and she wonders whether that only means American law and only concerns those who attend meetings.

The MCP Antitrust Policy is broader on both counts. Its term "participants" covers participants in the project and contributors to it, so Anneke is included. Participants use their best reasonable efforts to comply in all respects with all applicable state and federal antitrust and trade regulation laws, and also with the applicable antitrust or competition laws of other countries. The policy groups all of these together as the "Antitrust Laws". For Anneke, that means any competition law of her own country that applies to her counts as well.